A token copied into a notes file in the morning no longer works by the time Fatou returns to her cURL experiments. She is prototyping a quiz generator for a driving school against the Claude API and signed in with `ant auth login`.

Tokens from CLI sign-in are short-lived, so a pasted copy goes stale. Fatou has the `ant` CLI supply the token for each request by adding this option to every cURL command:

```bash
-H "Authorization: Bearer $(ant auth print-credentials --access-token)"
```

Each time it runs, `ant auth print-credentials` first renews the token if it has expired or is about to. Renewal can fail: if the command warns that it couldn't renew the token, she runs `ant auth login` again. The SDKs and the CLI need no such header, because they find the stored token on their own.